Two hundred model calls per session is the default ceiling for nested `claude -p` calls made through `--nested-model-access` on a Claude Code self-hosted runner. It is a call count, not a spending cap, and it starts over if the runner restarts or the session lands on a different runner. Change the number with `--nested-model-call-budget` or the variable below. Self-hosted environments run Claude Code cloud sessions on your own hosts and are a public beta for Team and Enterprise plans.

```bash
export SELF_HOSTED_RUNNER_NESTED_MODEL_CALL_BUDGET=50
```